**Comcast's assessment with Claude Mythos Preview**

Comcast, a global media and technology company, used Claude Mythos Preview in an assessment that covered 258 business-critical systems and approximately 170 million lines of code. During it, the model identified a critical authentication vulnerability in a public-facing platform. As Anthropic reported on October 6, 2026, the issue could have allowed an attacker to bypass authentication controls, and it was remediated before any evidence of exploitation was observed.